Some keys owned by a different organization keep working in a `limited` cloud sandbox and stay behind after the main migration of Claude API calls, because an admin added their owner under **Trusted organizations for sandboxes** on the Claude Console's Security page. These are trusted organizations' keys, and Claude Managed Agents (beta) users should clear them out as well. The work is done apart from the main migration, in the same follow-up job that covers the session organization's keys: the remaining calls leave the sandbox, and the keys are removed.